**Base64 source versus URL source: matching the form to the image's location**

The base64 source is the Claude API Python pattern for an image kept as a local file: the program reads the file, encodes it, and sends the result. The URL source serves an image that is available at a web address, and it passes only that address, with no reading or encoding step.

```python
import base64

with open("image.png", "rb") as f:
    image_data = base64.standard_b64encode(f.read()).decode("utf-8")

local = {"type": "image",
         "source": {"type": "base64", "media_type": "image/png", "data": image_data}}
hosted = {"type": "image",
          "source": {"type": "url", "url": "https://example.com/image.png"}}
```